Product planning, continuation strategy and licensing windows can all depend on when a patent expires, so a business may want notice even if no maintenance deadline is coming. For that reason Anthropic's ip-legal plugin lists patents that expire within the next 24 months. It likewise reports registered marks that are absent from the watch list kept in CLAUDE.md → Brand protection; adding them is the attorney's decision. These two checks, expiration horizon and unwatched assets, run under `/ip-legal:portfolio --audit` in the claude-for-legal repository.